**Paying Anthropic by bank transfer instead of by card**

An organization that uses the Claude API and would rather pay by bank transfer than by card has that choice if its API account is on monthly invoicing. Such an account can still pay with a credit or debit card, because Anthropic takes cards for every purchase. The extra option available to monthly-invoiced API accounts is the ACH bank transfer.